**Windows laptop, granted Bash to my plugin evals, and now every case errors out with a zero. Is my plugin broken?**

Probably not. When Bash or PowerShell is granted to `claude plugin eval`, Claude Code needs a sandbox backend to confine the commands. If the machine has none, it refuses each run instead of executing unconfined, and the case shows a run error and usually scores 0.

Native Windows has no sandbox backend, so run suites that grant a shell under WSL2. On Linux, the same refusal is avoided by installing `bubblewrap` and `socat` before you run the suite.